`/v1/compliance/review/cases` is the path that lists Safety Cases in the beta Safety Cases API, and calling it is the way to test access. On Claude Platform, set `ANTHROPIC_ADMIN_KEY` to the Console Admin API key first. With the Python SDK:

```python
import os
import anthropic

client = anthropic.Anthropic(api_key=os.environ["ANTHROPIC_ADMIN_KEY"])
cases = client.beta.compliance.review.cases.list(limit=100)
```

A 200 response shows that you can list Safety Cases, even when the list is empty. That reading also holds on Claude Platform on AWS and Claude Models on Google Cloud (Anthropic managed).